Keeping a database record of each finished Zoom meeting for billing means copying fields out of the webhook's `payload.object`. The meeting's `id`, `uuid` and `topic` identify it, `host_id` names the host, `start_time` and `end_time` bound it, `duration` becomes `durationMinutes`, and `participant_count` becomes `participantCount`. In the Zoom plugin's "Minutes Calculation for Billing" guide (partner-built, in anthropics/knowledge-work-plugins), this job belongs to `handleMeetingEnded(payload)`, which runs on `meeting.ended`.

```javascript
async function handleMeetingEnded(payload) {
  const { object } = payload;
  
  await db.meetings.insert({
    meetingId: object.id,
    uuid: object.uuid,
    topic: object.topic,
    hostId: object.host_id,
    startTime: object.start_time,
    endTime: object.end_time,
    durationMinutes: object.duration,
    participantCount: object.participant_count
  });
}
```